**How should triage and reviewer access differ on the S3 Case bucket?**

*Two teams: one sorts alerts, one investigates and replies. What does each get?*

Split by prefix, as Anthropic recommends for Enterprise Frontier Safeguards (beta), so that people who triage alerts don't see prompts and responses. Triage reads `review-cases/` and `review-notices/`; reviewers also read `transcripts/flagged/`.

Reading a prefix on Amazon S3 takes three permissions: `s3:GetObject` on that prefix, `kms:Decrypt` on the bucket's key, and `s3:ListBucket` on the bucket. Restrict the last one with an `s3:prefix` condition, because the rest of `transcripts/` can hold requests that don't lead to a Safety Case.

Reviewers who write responses need two more: `s3:PutObject` on `review-responses/*` and `kms:GenerateDataKey` on the key.